**Finding the prompt above the text you are reading**

Partway through a long reply, the prompt that came before it may no longer be on screen. Claude Code's fullscreen rendering, currently a research preview, keeps that context in sight whenever you have scrolled up: the latest prompt to have passed above the view is shown in dim text along the top of the conversation. This element is the header row, and you can jump straight to that prompt by clicking it.